Mei is writing a TypeScript agent for a ticket reseller, and its price feed returns error pages at busy times. She wants Claude to learn whether the server refused the request or the fetch itself broke.

In the Claude Agent SDK, a custom tool built with the `tool()` helper can separate the two. When `response.ok` is false, the handler returns the status and status text as an error result. A `try/catch` around the call handles a network error or invalid JSON. In both branches, `isError: true` labels the result as a failed call, and Claude reads Mei's wording rather than the raw error message.

```typescript
import { tool } from "@anthropic-ai/claude-agent-sdk";
import { z } from "zod";

tool(
  "fetch_data",
  "Fetch data from an API",
  { endpoint: z.string().url().describe("API endpoint URL") },
  async (args) => {
    try {
      const response = await fetch(args.endpoint);
      if (!response.ok) {
        return {
          content: [
            { type: "text", text: `API error: ${response.status} ${response.statusText}` }
          ],
          isError: true
        };
      }
      const data = await response.json();
      return { content: [{ type: "text", text: JSON.stringify(data, null, 2) }] };
    } catch (error) {
      return {
        content: [
          {
            type: "text",
            text: `Failed to fetch data: ${error instanceof Error ? error.message : String(error)}`
          }
        ],
        isError: true
      };
    }
  }
);
```